Someone who is not a Primary Owner, Owner, or Admin of a Claude Enterprise organization can still gather feedback from members through in-product questions if their custom role grants Analytics view access. That permission lets them both create and view Claude surveys, as the three named roles can. The feature is in beta for Enterprise plans and is unavailable during that period to organizations with customer-managed encryption keys (CMEK).